**A developer exports a `CLAUDE_CODE_USE_*` variable and stops receiving our server-managed settings. Can't I just override it with an `env` block in managed settings?**

Not in a way that brings the fetch back. A shell export of a `CLAUDE_CODE_USE_*` provider variable or a non-default `ANTHROPIC_BASE_URL` makes Claude Code skip fetching server-managed settings, and a server-managed `env` block travels through that very fetch, so it never arrives to clear anything.

An `env` block in endpoint-managed settings (those deployed to the device by MDM, registry policy or a managed settings file) does reach the session, but too late. Claude Code evaluates eligibility first and applies managed `env` blocks afterward. The endpoint value alters which provider the session selects, while the server fetch remains skipped.